`credit_curve` is the LSEG tool behind step 4 of the `/analyze-bond-rv` command in the LSEG Financial Analytics Plugin, where it provides the credit spread curve. The call has two parts in a fixed order: a search by country/issuerType comes first, and the calculation follows. The command then reads the credit curve spread at the maturity that matches the bond and uses it in the bond's spread decomposition.